**What to hold constant when sending the follow-up request**

A tool workflow on the Claude API takes at least two calls: one where Claude asks for a tool, and one that returns the result. With extended thinking on Claude Sonnet 5.5, the second call replays thinking blocks that are tied to the context they were created in. Rewording the instructions or changing a tool definition in between breaks that tie, which by default means a 400 for accounts created on or after August 31, 2026. Three things should be the same from call to call: the system prompt, the tools and the thinking configuration.